Making a native C++ library usable from .NET involves setting up the project and laying out classes, passing events from native to managed code, and cleaning up. The video-sdk/windows skill in the partner-built Zoom plugin assigns these to Pattern 1 (basic wrapper structure), Pattern 3 (`gcroot` callbacks) and Pattern 4 (destructor and finalizer, for `IDisposable`). They are three of eight patterns, meant for any native C++ library and not only the Zoom Video SDK, in the skill's C++/CLI Wrapper Patterns guide.